**Two Opus versions, two Bedrock profiles**

Priya runs the developer platform at a logistics company whose engineers use Claude Code on Amazon Bedrock. One team works with Opus 4.7 and another with Opus 4.6, and each version has its own inference profile. She keeps editing `ANTHROPIC_DEFAULT_OPUS_MODEL` back and forth, because that family-level variable holds only one model ID for the `opus` alias.

Claude Code's `modelOverrides` setting fits this case. It maps individual Anthropic model IDs to the provider-specific strings that Claude Code sends to the provider's API, so several versions in one family can each have a distinct ID. Priya adds it to a settings file:

```json
{
  "modelOverrides": {
    "claude-opus-4-7": "arn:aws:bedrock:us-east-2:123456789012:application-inference-profile/opus-prod",
    "claude-opus-4-6": "arn:aws:bedrock:us-east-2:123456789012:application-inference-profile/opus-46-prod"
  }
}
```

When an engineer selects a mapped model in the `/model` picker, Claude Code uses her value instead of the built-in default.